A second server under the path of an MCP server's URL breaks a rule of the Keycloak setup for self-hosted Claude Managed Agents. For each realm, a single MCP server is listed, by its full URL, and that URL's path holds no other server. The person who does the listing is the deployment's operator, acting on the Keycloak administrator's instructions during realm setup.